Claude Haiku 5.5 improved on Claude Haiku 4.5 in both pass rate and cost on a Claude Managed Agents task set that Anthropic measured. At `medium` effort, Claude Haiku 5.5 passed 93% of attempts, while Claude Haiku 4.5, run as served, passed 62%. Each model had one run. The newer model cost about 84% less per passed attempt, and token cost per attempt fell from $0.041 USD to about $0.010 USD.